**If I pass an ID from another company's org, I'd get 403 from the Claude Tag API, right?**

No, you get `404`. The Claude Tag API, a beta for Claude Enterprise organizations, uses that status for three ID problems:

- The ID names something that wasn't found.
- The ID names something that isn't your organization's.
- The ID is for a Slack Enterprise Grid workspace that isn't set up yet.

The offending ID can sit in the path, the body or the query, so check all three. To confirm that an ID is the cause, list your workspaces with the same key and headers and no filter. A `200` there means the IDs in the failed request need correcting.